**Trusting an `https://` upstream behind an MCP tunnel**

With default settings, the proxy in a Claude Platform MCP tunnel (research preview) has nothing to validate an upstream certificate against: no certificate authority (CA) bundle is configured, and the system bundle is not trusted. A route whose upstream URL begins with `https://` therefore needs a trust anchor added. Supplying a bundle is done through `upstream.tls.ca_file`, and trusting the system's CAs is done by enabling `upstream.tls.include_system_cas`. Either one meets the requirement, and setting both does too.